creative-review is included in the Whatagraph Marketing plugin for Claude. It reviews ad creatives on Meta, Google, TikTok, LinkedIn and other channels by looking at the actual images next to their results. According to the plugin's Claude marketplace listing, the review covers winners, losers, what the best ones share, and fatigue, the decline in an ad's results as its audience tires of it.